The Content Credential on signed code execution output changes a file's bytes even though its visible content stays the same. On the Claude API, this C2PA manifest is embedded in the metadata of supported image, video, and audio files and adds a few kilobytes. As a result, the copy you download through the Files API has a different size and a different checksum from the copy that exists inside the container.